Can you name the sites before the run starts? That question settles the network setup for a Claude Managed Agents job that reads the web. A report on a fixed set of competitors has known sites, which go into `allowed_hosts` on an environment with `limited` networking; listed hosts open to the sandbox along with the web tools. A job whose sites cannot be listed beforehand has `unrestricted` networking as its alternative. Because everything in the sandbox then gets full egress, the user should be warned and make the call, and no secret or sensitive file belongs in that sandbox.